Suppose an AI security server for Claude Enterprise Inference hooks approves a PDF from its label during a beta file check, with **Send file content** off, and then sees wording from that PDF arrive anyway. Nothing is misconfigured. The file frame held none of the file's content, but Anthropic also sends the server prompt frames, and one of them can carry text extracted from a file the server allowed. Those prompt frames flow whenever **Check prompts and tool calls** is on, which is how the switch starts out.